**Continuation-only output from a prefilled request**

The continuation is all that a Claude Messages API response holds when the request ends with a prefill, a developer-written `assistant` message placed last in `messages`. Prefills work on Claude 4.5 and earlier models that aren't retired. The API never echoes the prefilled words, so the application does the joining. In Python, with `message` as the response:

```python
prefill = "The answer is ("
continuation = next(block.text for block in message.content if block.type == "text")
full_text = prefill + continuation  # "The answer is (" + "C" -> "The answer is (C"
```